`ImportError: PortAudio library not found` is an error that the ElevenLabs <> Claude cookbook, found at `third_party/ElevenLabs` in the anthropics/claude-cookbooks repository, classes as a dependency issue for its low-latency voice assistant. Audio playback failures fall under the same heading. The remedy has two stages. First, install the system dependencies PortAudio and FFmpeg using the method for your operating system. Second, reinstall the Python dependencies:

```bash
pip install -r requirements.txt
```